Before wiring a support-ticket summarizer to Claude, a backend developer spends a day writing a script that scrambles product names in every request. Her worry is that the tickets will end up teaching a future model.

For that particular worry, Anthropic's commercial position is direct. Anthropic does not use data shared through its commercial products, such as the Anthropic API and Claude for Work (Team or Enterprise plan), to train its models. There is one exception: a customer can choose to participate in Anthropic's Development Partner Program. Her summarizer calls the Anthropic API, so the step that settles the training question is confirming whether her company has chosen to join that program. If it has not, the tickets are not used for training. The statement concerns commercial products; Claude Free, Pro and Max, and Claude Code used from those accounts, are covered separately.